**`AADSTS50194` in the Claude Office add-in**

`AADSTS50194: …not configured as a multi-tenant application` / `Use a tenant-specific endpoint` is an Entra token failure explained in the debug command of Anthropic's claude-for-msft-365-install plugin. It means that the `graph_client_id` (or the `entra_scope` resource app) is a single-tenant app, and that the add-in build is old enough to still request tokens against the `/common` authority. Newer builds resolve a tenant-specific authority automatically when `graph_client_id` is set. The fix is to have users update to the latest add-in version; an old build has no manifest workaround.